**How large copied S3 files can be in a Bedrock agent session**

One hundred megabytes is the most that a single copied S3 file may hold in Claude Managed Agents on Amazon Bedrock (beta API), and 250 MB is the total for all such files in one session. A megabyte here means 1,000,000 bytes. Three files of 90 MB each would pass the per-file limit but exceed the session total. Each file is declared as an `s3_object` resource with `type`, `mount_path`, `region` and `s3_uri`, to which `description` and `instructions` may be added.